`web_fetch`, the Claude API tool that retrieves webpages and PDF documents, looks at a URL's origin before it retrieves anything. For security reasons, the address must already be in the conversation, and it must have arrived through one of three routes: a user message, the result of a client-side tool (one that your application runs), or an earlier web search or web fetch result. When the URL never came up earlier in the conversation, the fetch result is an error whose code is `url_not_in_prior_context`.